**Which model writes the summary in the Claude Cookbook web page recipe**

When the Claude Cookbook's Python recipe for summarizing web page content asks the Claude API for a summary, the request names its model through a variable defined earlier, during setup:

```python
MODEL_NAME = "claude-haiku-5-5"

response = client.messages.create(model=MODEL_NAME, max_tokens=2048, messages=messages)
```

Here `client` is an `Anthropic()` client from the Anthropic Python library, and `messages` holds the prompt containing the fetched page. The model that receives this request is Claude Haiku, and the exact identifier held in `MODEL_NAME` is `claude-haiku-5-5`.